**Retrieving a telemetry destination on Claude Platform on AWS: same bearer token as usual?**

*We run Claude Platform on AWS. I planned to reuse the api.anthropic.com curl with `Authorization: Bearer` to read a telemetry destination. Does that carry over?*

The AWS version of the call looks different. For Retrieve a Telemetry Destination (a beta organization endpoint), you target a regional AWS host and sign the request with AWS SigV4 credentials:

```bash
curl https://aws-external-anthropic.$AWS_REGION.api.aws/v1/organizations/telemetry_destinations/$DESTINATION_ID \
    -H 'anthropic-version: 2026-10-21' \
    --aws-sigv4 "aws:amz:$AWS_REGION:aws-external-anthropic" \
    --user "$AWS_ACCESS_KEY_ID:$AWS_SECRET_ACCESS_KEY" \
    -H "x-amz-security-token: $AWS_SESSION_TOKEN" \
    -H "anthropic-workspace-id: $ANTHROPIC_AWS_WORKSPACE_ID"
```

`AWS_REGION` appears twice, in the hostname and in the signing string. The session token goes in `x-amz-security-token`, the workspace ID in `anthropic-workspace-id`, and `DESTINATION_ID` is the `tdst_...` ID.